**Do I have to buffer and stitch chunks together to rebuild one of Claude's thinking titles, the way I accumulate streamed text?**

No stitching is needed. With thinking titles (the Messages API beta enabled by streaming, `thinking.display` set to `"titles"`, and the `thinking-display-titles-2026-12-01` header), each status line arrives as its own `content_block_delta` event. Its `delta` has the type `thinking_delta`, and the `thinking` string ends in a newline:

```sse
event: content_block_delta
data: {"type":"content_block_delta","index":0,"delta":{"type":"thinking_delta","thinking":"Outlining the provisioning and replication setup step.\n"}}

event: content_block_delta
data: {"type":"content_block_delta","index":0,"delta":{"type":"thinking_delta","thinking":""}}
```

The second event above shows the case to ignore: a `thinking_delta` whose `thinking` string is empty. Skip those, and when a non-empty one arrives, replace the label so that the user sees the latest title.